A developer at a bike rental shop checked the booking page in his desktop browser's phone preview, and it looked fine. Then the owner opened it on her iPhone and found the bar pinned to the bottom hiding part of the page.

Anthropic's article "Build responsive web layouts" (October 10, 2025) explains the gap. Browser simulators, such as the responsive design mode in Chrome DevTools, provide a useful approximation but don't perfectly replicate actual device behavior. Touch targets that seem adequate in desktop dev tools often feel cramped on real phones. Notches, dynamic toolbars and soft keyboards change the viewport height, and simulators can miss the resulting layout issues entirely. The article's example is a fixed-position footer that looks fine in Chrome's device emulator but might cover important content when the iOS Safari address bar expands. Many teams keep actual phones and tablets for real device testing.